**Q: The MCP spec already has Draft, Current and Final. Why would features need their own set of states too?**

Draft, Current and Final, as defined in the Model Context Protocol versioning guide, apply to a specification revision as a whole and describe how editorially mature that document is. They cannot tell you whether one message or field inside a Current revision is on its way out. SEP-2596 (Specification Feature Lifecycle and Deprecation Policy), a Process SEP (an MCP specification proposal) created 2026-04-17 and now Final, addresses this with a separate state model for individual features: Active, Deprecated and Removed. A revision can therefore be Current while a feature inside it is Deprecated. SEP-2596 records the design as accepted; the current specification and its changelog hold the authoritative requirements.